**Prompt review: a first draft for a Claude Cowork board analysis**

A colleague submitted this opening prompt for Claude Cowork:

```
Look at our decks and make something about the economy.
```

**What is missing.** The draft gives no goal, names no web source, sets no limit on the time period, and does not say what to make or where to put it. A good brief for an analysis task leads with the goal, names the sources, draws a clear boundary around the data, and specifies the deliverable and its save location.

**Suggested rewrite.**

```
For our board meeting, compare our growth to the broader economy.
Take revenue from the Q1-Q4 2025 board decks. Get GDP growth and
inflation for those quarters from FRED using Claude in Chrome.
Create a comparison chart and a summary, and save them to my desktop folder.
```

FRED is the economic data site, and Claude in Chrome is the connector through which Claude opens it. The rewrite reads like a handoff to a capable colleague, and after sending it the author can let Claude run.

**What to expect next.** Claude may still ask a few questions, such as where to put the emphasis or how to structure the output, and answering them leads to a more finished result. It then lays out its steps and marks each as done.

**Note on the deliverable.** For this kind of request, Claude can return a PNG comparison chart ready for a deck and a Markdown summary holding talking points for the board discussion. If the author really needs a slide, they should say so: Claude Cowork can create a formatted PowerPoint slide with the chart, the key numbers and talking-point bullets, saved to a named folder such as board-prep.